`grant_types_supported` holds two values for signing in with Claude (beta): `authorization_code` and `refresh_token`. Its neighboring discovery fields each hold one value:

```
response_types_supported                        code
response_modes_supported                        query
code_challenge_methods_supported                S256
authorization_response_iss_parameter_supported  true
```

Together these fields describe the supported flow. A client library configured for sign-in uses the `code` response type, the `query` response mode and the `S256` code challenge method, since no alternatives are listed.